Play is the button above an artboard in Claude Design that runs a clickable prototype. Press it when the screens don't react to clicks. Some artboards have no Play button at all; in that case, ask Claude to make the artboard clickable. People with view or comment access to a shared design can use Play as well.